**Marketplace permissions for Claude Code on Amazon Bedrock**

Besides its model and inference profile permissions, Claude Code on Amazon Bedrock has AWS Marketplace permissions in its IAM policy: `aws-marketplace:ViewSubscriptions` and `aws-marketplace:Subscribe`. Their `Resource` is the wildcard `"*"`, and the restriction comes from a condition block:

```json
"Condition": {
  "StringEquals": {
    "aws:CalledViaLast": "bedrock.amazonaws.com"
  }
}
```

Keep that condition when you write the policy, because it ties both actions to the Amazon Bedrock service name. The statement holding them is the policy's second one, named `AllowMarketplaceSubscription`.